**Is the `ce-plugins` beta header mandatory when I fetch a plugin marketplace?**

You can leave it off. The Claude API's Get Plugin Marketplace endpoint, part of the Plugins API for Claude Enterprise organizations, accepts `anthropic-beta: ce-plugins-2026-09-01` but does not require it. There is one rule to follow if you omit it: a request without that beta header must send the `anthropic-version` header. This request is valid with no beta header because it supplies the version:

```bash
curl https://api.anthropic.com/v1/organizations/plugin_marketplaces/$MARKETPLACE_ID \
    -H 'anthropic-version: 2026-10-21' \
    -H "Authorization: Bearer $ANTHROPIC_API_KEY"
```

A request that sends neither header doesn't meet the endpoint's requirements.